A freelance developer has taken over a dozen repositories from a publishing client. He suspects that they hold years of shortcuts, some security holes, and outdated versions, but he has no list of what is wrong, and he would like help fixing it once he does.

The AWS Transform plugin in the Claude plugin marketplace offers what it calls continuous modernization analysis. This analysis scans repositories for three kinds of findings: tech debt, security vulnerabilities, and upgrade opportunities. The work goes beyond a report, since the plugin then remediates those findings directly.

With AWS Transform installed, the developer starts the scan by asking Claude to "assess this codebase for tech debt", the prompt that the plugin's listing gives for running continuous modernization analysis.